Once Docker's disk has no space left, the usual method of copying a session's files through a container no longer works for self-hosted Claude Managed Agents on Docker Compose. On Linux, read the volume directly from the host and write the copy to a different disk, doing so before the volume is deleted. The command runs `tar` inside the volume's mountpoint:

```bash
(umask 077 && sudo tar \
  -C "$(docker volume inspect -f '{{.Mountpoint}}' <volume-name>)" \
  -cf - . > <file-on-another-disk>)
```